Temporary Ban is level 3 of the four consequence levels in the Code of Conduct for Anthropic's anthropics/claude-code-action repository. It applies to a serious violation of community standards, including sustained inappropriate behavior. The person is banned from any sort of interaction or public communication with the community for a specified period of time. During that period no public or private interaction with the people involved is allowed, including unsolicited interaction with those enforcing the Code of Conduct. Violating these terms may lead to a permanent ban.